An independently verifiable record that a person was first to register a piece of work is what comes back from spArxx.io, according to the company's own description. That record takes the form of a timestamp. The service, offered as a connector in the Claude marketplace, presents itself as meant for human creators who want to register and protect the things they have brought into existence.